Shop Pay, Shopify's wallet, is connected inside Claude Duet (a research preview for Pro and Max plans in the US) in three steps:

1. Select your avatar in Claude Duet.
2. Select the option to connect payments and choose Shop Pay. On mobile, you can instead select it from the recommended connectors list.
3. Sign in to your Shop Pay account and approve access.

Once connected, Claude Duet can pay for purchases that you approve.